**Setup's done: AKS, Entra Workload Identity, Anthropic federation rule. What does a passing test look like?**

Run the token exchange from inside a labeled pod. This Python SDK sample fetches the Microsoft Entra token, and the SDK trades it at `POST /v1/oauth/token` for an Anthropic access token. `<APP_ID>` is the client ID of the Claude API audience app registration.

```python
import os
from pathlib import Path

import anthropic
import requests
from anthropic import WorkloadIdentityCredentials


def fetch_entra_token_via_federation() -> str:
    federated_token = Path(os.environ["AZURE_FEDERATED_TOKEN_FILE"]).read_text()
    response = requests.post(
        f"https://login.microsoftonline.com/{os.environ['AZURE_TENANT_ID']}/oauth2/v2.0/token",
        data={
            "client_id": os.environ["AZURE_CLIENT_ID"],
            "grant_type": "client_credentials",
            "scope": "api://<APP_ID>/.default",
            "client_assertion_type": "urn:ietf:params:oauth:client-assertion-type:jwt-bearer",
            "client_assertion": federated_token,
        },
        timeout=5,
    )
    response.raise_for_status()
    return response.json()["access_token"]


client = anthropic.Anthropic(
    credentials=WorkloadIdentityCredentials(
        identity_token_provider=fetch_entra_token_via_federation,
        federation_rule_id=os.environ["ANTHROPIC_FEDERATION_RULE_ID"],
        organization_id=os.environ["ANTHROPIC_ORGANIZATION_ID"],
        service_account_id=os.environ["ANTHROPIC_SERVICE_ACCOUNT_ID"],
        workspace_id=os.environ.get("ANTHROPIC_WORKSPACE_ID"),
    ),
)

message = client.messages.create(
    model="claude-opus-5-6",
    max_tokens=1024,
    messages=[{"role": "user", "content": "Hello from Azure"}],
)
print(next(block.text for block in message.content if block.type == "text"))
```

When Workload Identity Federation is configured correctly, the exchange answers with status `200`. The response holds an `access_token` that begins with `sk-ant-oat01-` and an `expires_in` value counted in seconds.